**Porting a Claude agent from Python: what replaces the bash tool dict?**

*Our Python code passes `{"type": "bash_20250124", "name": "bash"}`. The rewrite could land in C#, PHP, Go or Java.*

Each of those four Claude API SDKs has a dedicated type for the bash tool.

C#, from `Anthropic.Models.Messages`:

```csharp
Tools = [new ToolBash20250124()]
```

PHP:

```php
tools: [new \Anthropic\Messages\ToolBash20250124()]
```

Go:

```go
anthropic.ToolUnionParam{OfBashTool20250124: &anthropic.ToolBash20250124Param{}}
```

Java, from `com.anthropic.models.messages`:

```java
.addTool(ToolBash20250124.builder().build())
```

None of them takes an input schema, since the bash tool's schema is built into the model and cannot be modified. In Go, watch the word order: the field is `OfBashTool20250124` while the type is `ToolBash20250124Param`. The tool stays client-executed in every language, so the port also needs the code that runs commands in isolation and returns a `tool_result`.